**The Knock MCP connection**

Knock is the name of the MCP connection included in the Knock plugin for Claude, a plugin that provides skills and MCP tools for building notifications with Knock. The connection shares its name with the plugin. According to the plugin's listing in the claude.com marketplace, it connects to mcp.knock.app. It appears under "What's included" together with the plugin's seven skills, whose names all begin with `knock-`.